# Compatibility review: can our two Claude services adopt OpenTelemetry tracing?

**Scope.** A Python summarizer calls `claude-opus-5-6` through the Claude API. A C# ticket router calls Claude through Microsoft Foundry. Both use the Anthropic SDK, and we want its OpenTelemetry spans, the records of its requests and tool uses.

**Platform check.** OpenTelemetry tracing with the Anthropic SDK is stable on the Claude API and on Microsoft Foundry, so both services qualify. It has the same stable status on Claude Platform on AWS, Amazon Bedrock, Amazon Bedrock (bedrock-runtime), and the Anthropic managed and Google managed forms of Claude Models on Google Cloud.

**Model check.** The summarizer's model is supported. The router's team should confirm its model ID against the supported set, grouped here by version:

| Version | Supported model IDs |
|---|---|
| 5.6 | `claude-opus-5-6`, `claude-sonnet-5-6` |
| 5.5 | `claude-opus-5-5`, `claude-sonnet-5-5`, `claude-haiku-5-5` |
| 5.2 | `claude-fable-5-2`, `claude-mythos-5-2` |
| 5.1 | `claude-fable-5-1`, `claude-mythos-5-1` |
| 5 | `claude-fable-5`, `claude-mythos-5`, `claude-opus-5`, `claude-sonnet-5` |
| Preview | `claude-mythos-preview` |
| 4.6 to 4.8 | `claude-opus-4-8`, `claude-opus-4-7`, `claude-opus-4-6`, `claude-sonnet-4-6` |
| 4.5 | `claude-opus-4-5-20251101`, `claude-haiku-4-5-20251001` |

**Dependency changes.** The Python summarizer has no OpenTelemetry SDK, so it upgrades the Anthropic package and adds one:

```bash
pip install --upgrade anthropic
pip install opentelemetry-sdk
```

The C# router already uses the OpenTelemetry SDK and only needs the latest Anthropic package:

```bash
dotnet add package Anthropic
```

Had the router been new to OpenTelemetry, it would also have run `dotnet add package OpenTelemetry.Exporter.Console` to get a console exporter for printing spans.